How much had a Claude Managed Agents session consumed when its budget paused it? The answer is on the event stream, one event ahead of the pause notice. That notice is `session.status_idle` with the stop reason `budget_reached`, and directly before it the platform always emits a snapshot of cumulative usage and tracked list cost. Read that snapshot, named `session.usage`, and no extra fetch is needed.